A LegalZoom Business Attorney Plan is required for the part of LegalZoom's Claude marketplace plugin that reaches a human lawyer. With that plan, a user can be connected straight to a LegalZoom attorney, and the full context of the conversation is carried into the handoff. Within the LegalZoom plugin, this direct connection is made by the skill named `attorney-assist`.